**I prefer editing config files to running commands. Does Claude Code use a different MCP format for each scope, and which file should I write by hand?**

The format is the same everywhere. Claude Code stores MCP (Model Context Protocol) server entries at three scopes: local and user, both in `~/.claude.json`, and project, in `.mcp.json` at the project root. A server entry uses identical JSON in all of them.

The file most worth hand-writing is the project-scope `.mcp.json`. It gets checked into the repository, so it doubles as configuration-as-code for your team: the server definitions are available to everyone who clones the project. Local and user entries are private to you, and `claude mcp add` writes them.